A 95% interval running from 2.5 points lower to 0.7 higher includes zero, and the 0.9-point dip recorded by the Claude Opus 5 judge was reported as no clear change. Regrading with Claude Opus 4.6 gave a drop of 1.9 points (95% interval 0.2 to 3.7 lower). The typical question, meanwhile, cost 9% less and took 14% less time. These are Anthropic's Humanity's Last Exam results for one Claude Opus 5.5 agent on the Claude API, prompted with an urgency sentence and a clock of elapsed seconds.